The algorithmic-art skill in Anthropic's anthropics/skills repository lays out its work in two steps. Claude first creates an algorithmic philosophy and writes it as a .md file. It then expresses that philosophy as p5.js generative art, delivered as .html and .js files. Each of the three output types has its own role: .md files hold the philosophy, .html files provide the interactive viewer, and .js files contain the generative algorithms.